**Why does my screenshot-heavy Claude Code session hit one slow response every so often and then go back to normal?**

You're probably seeing prompt cache rebuilds caused by image removal. The prompt cache reuses the unchanged start of each request, called the prefix, and the match must be exact. When a request would exceed the image and PDF count limit or the total size cap, Claude Code removes older images, which alters the messages that contained them. The following request then has to reprocess everything from the earliest altered message forward. Claude Code removes images a batch at a time, so you pay with one slower turn for each batch instead of a slowdown on every new screenshot.